**Claude ran some code, but I got `UserPromptSubmit operation blocked by hook` instead of results. I didn't submit anything!**

Your hook treated the code's output as a prompt. In Code Mode, the experimental Claude Code feature in which Claude writes JavaScript that makes tool calls, that line in Claude's reply means your `UserPromptSubmit` hook received the output from the code as a prompt and blocked it. Sometimes Claude reports only the reason the hook gave. In that case, ask Claude to quote the message it received, and check whether it contains that text. The problem belongs to versions before v2.1.328, because on v2.1.328 or later `UserPromptSubmit` hooks don't receive code output.